**Q: We're on Claude Opus 4.8 and considering Claude Opus 5. What are the specs, and how much more will it cost?**

The per-token price is the same: Claude Opus 5 costs $5 / $25 USD per MTok (million tokens), matching Claude Opus 4.8. It launched on July 24, 2026, as a step-change improvement over Claude Opus 4.8, with the model ID `claude-opus-5`.

Its context window is 1M tokens, and that figure is both the default and the maximum. Output can reach 128k tokens. Thinking is on by default on Claude Opus 5, which is worth knowing when you test your existing requests against it.